The team behind a code-review bot on `claude-opus-4-8` wants another model to suggest a review strategy on large pull requests. Their settings screen offers every Claude model in a dropdown, and some choices, such as `claude-sonnet-5`, produce `400 invalid_request_error`.

The Claude API's advisor tool (beta `advisor-tool-2026-03-01`) pairs an executor, the request's top-level `model`, with an advisor, the `model` in the tool definition that supplies strategic guidance. Only certain pairs are valid, so the dropdown should be filtered by executor.

For `claude-opus-4-7` and `claude-opus-4-8` executors, the valid advisors are `claude-mythos-5-2`, `claude-fable-5-2`, `claude-mythos-5-1`, `claude-fable-5-1`, `claude-mythos-5`, `claude-fable-5`, `claude-opus-5-6`, `claude-sonnet-5-6`, `claude-opus-5-5`, `claude-opus-5`, `claude-opus-4-8`, `claude-opus-4-7`, or `claude-sonnet-5-5`. The only Sonnet models among them are `claude-sonnet-5-6` and `claude-sonnet-5-5`. A working definition looks like this:

```json
{"type": "advisor_20260301", "name": "advisor", "model": "claude-sonnet-5-5"}
```